Balance Trends (`BALANCE_TRENDS`) is a TRES Finance report type covered by the analysis playbook of the tres-report-analyzer skill, part of the TRES Finance plugin for Claude Code. On its raw_data tab, the playbook has Claude repeat the Asset Balances checks and then add more: the top 5 positive movers by Amount Change (T) or Fiat Value Change ($), the top 5 by decline, assets that went from positive to zero (fully withdrawn or sold), and new assets (previous = 0, current > 0). Claude is also told to compare Previous Fiat Value to the current value, isolating price change from quantity change.